**Q: I'm new to evals. How does the Claude Cookbook's RAG notebook decide whether an answer is right? Does it just match strings? And is it slow?**

It uses a model as the grader. In the end-to-end evaluation of the Claude Cookbook retrieval augmented generation guide (July 2, 2024), Claude compares each Generated Answer with a Correct Answer and returns its reasoning plus a true/false verdict. Claude 3.5 Sonnet was the judge in the recorded run, and it accepted differently worded answers with the same substance. The output has this shape:

```xml
<content>
<explanation>The Generated Answer is correct. ...</explanation>
<is_correct>true</is_correct>
</content>
```

The recorded 100-question Basic RAG run took about 8 minutes 45 seconds. Running the evaluations in full can hit rate limits depending on your usage tier, so consider skipping the full end-to-end eval if you need to conserve tokens.